# Glossary: five SDK names in Claude structured outputs

Structured outputs make Claude's response follow a schema. The JSON outputs feature takes that schema in the `output_config.format` request field, and the SDK helpers fill in the field from a type in the host language. The entries below define names that appear in such code.

**`zodOutputFormat()` (TypeScript).** This function, imported from `@anthropic-ai/sdk/helpers/zod`, wraps a Zod schema and transforms it for `output_config.format`. Checking the reply is a separate job that belongs to `client.messages.parse()`, which validates it and places the result in `response.parsed_output`, typed to match the schema. No hand-written parsing step follows.

**`StructuredMessageCreateParams<T>` (Java).** This is the type that `MessageCreateParams.builder()` produces once a class has been passed to `.outputConfig()`, as in `.outputConfig(ContactInfo.class)`. The SDK derives a JSON schema from the class and validates it locally. A constraint that the API does not support is rejected, and the schema is not transformed.

**`Parsed()` (C#).** After a call to the generic `Create<T>()` overload, the SDK parses each text block back into `T`, and `block.Parsed()` supplies the value. The first typed result, if there is one, is picked out like this:

```csharp
if (response.Content.Select(block => block.Parsed()).OfType<ContactInfo>().FirstOrDefault() is { } contact)
{
    Console.WriteLine(contact);
}
```

**`parsedOutput()` (PHP).** This method on the message returns an instance of the model class when parsing succeeds. A failed parse gives `null` or an error array, so `if ($contact instanceof ContactInfo)` belongs ahead of any property read.

**`client.Beta.Messages.New` (Go).** This method accepts a Go struct as the schema, a capability that is in beta. Its stable counterpart, `client.Messages.New`, supports structured outputs through a raw JSON schema.